**Q: I'm on Windows and about to start a Zoom Video SDK app in Flutter. What should I do before I touch the Zoom package?**

Get Flutter installed and confirm that it works. That is the first step in the Flutter setup guide of the Zoom plugin's Video SDK skill (the Zoom plugin is a partner-built Claude plugin in Anthropic's knowledge-work-plugins GitHub repository), which says to install and verify Flutter before wiring in the SDK. On Windows, the guide clones the stable branch and then runs two checks:

```bash
git clone https://github.com/flutter/flutter.git -b stable --depth 1 <install path>

<install path>\bin\flutter.bat --version
<install path>\bin\flutter.bat doctor -v
```

If Flutter is not on PATH in your shell, keep using the full path to `flutter.bat` for every Flutter command, not only these two.